**What can I do with emails through the Zoom Events API? I'd like to know whether an event's emails went out.**

Two email operations are listed in the Events reference of the partner-built Zoom plugin (Anthropic's knowledge-work-plugins repository), and both are GET requests:

```
GET /zoom_events/events/{eventId}/email_types
GET /zoom_events/events/{eventId}/email_types/{emailTypeId}/send_status
```

The first, with operation ID `listEmailTypes`, lists the email types of an event. The second, `listEmailSentStatuses`, lists the sent status of event emails, which is the one that answers your question. Its path takes an `{emailTypeId}` in addition to the `{eventId}`, and it ends in `send_status`.